`Init:Error`, `Init:CrashLoopBackOff` and `CrashLoopBackOff` are statuses a new pod can show in a stalled Helm rollout of a Claude Enterprise MCP tunnel. For the two `Init:` statuses, read the `check` container's log:

```bash
kubectl -n mcp-tunnel logs <pod> -c check
```

A certificate error there leads to the causes of `tls handshake failed`. Any other error names a value to correct before you apply the change. For `CrashLoopBackOff`, run both commands below, correct the named value and apply the change:

```bash
kubectl -n mcp-tunnel logs <pod> -c tunnel-client --previous
kubectl -n mcp-tunnel logs <pod> -c mcp-proxy --previous
```